Added hosts go first and the install that they were added to goes second when a Claude Enterprise MCP tunnel's running install must be taken away before its replacement is set up. For the install's removal, use the name and directory that belong to that first install, not the ones chosen for the replacement. This sequence is the early removal step of changing the tunnel's certificate option.